A Skill, in the Agent Skills feature of the Claude API, is a folder with an organized set of contents: instructions, scripts, and resources. Attaching one gives Claude capabilities it would not otherwise have in that request. The Messages API integrates Skills through the code execution tool, and the code execution environment is where they run.